**A valid, authorized request that the resource's state refuses**

Sometimes nothing is wrong with a Claude Compliance API request or with the key that sent it, yet the resource is in a state that rules the operation out. Code that sorts failures only by `error.type` will group this case with 400 Bad Request, because both bodies carry `invalid_request_error`. The distinguishing signal is the status code, and for a clash with the resource's current state it is 409 Conflict.